**How do I get just the token out of `spire-agent api fetch jwt`? One of our hosts doesn't even have `-output`.**

When checking a JWT-SVID (a SPIFFE identity token) for Workload Identity Federation with the Claude API, the extraction depends on your SPIRE version. With `-output json`, you get an array of two elements, the SVID response and the bundle response, and this pulls out the bare token:

```bash
spire-agent api fetch jwt \
  -audience https://api.anthropic.com \
  -socketPath /run/spire/sockets/agent.sock \
  -output json \
 | jq -r '.[0].svids[0].svid'
```

Versions lacking the `-output` flag print a labeled block. Filter that default output for the token line:

```bash
spire-agent api fetch jwt \
  -audience https://api.anthropic.com \
  -socketPath /run/spire/sockets/agent.sock \
 | awk '/^[[:space:]]*eyJ/{print $1; exit}'
```